**Encrypting `requestState` under MCP SEP-2322**

`requestState`, the opaque string an MCP server sends through the client between round trips, SHOULD be encrypted if tampering is a concern. Model Context Protocol proposal SEP-2322 (created 2026-02-03, Final) lets each server pick its own encryption algorithm and offers AES-GCM and a signed JWT as examples. The stated goal is to ensure both confidentiality and integrity. Encryption is a conditional recommendation, whereas validating any `requestState` received in a request is always mandatory for the server.